**Forum answer: "Why does my JSON request to Claude Opus 4.5 fail with a 400?"**

*Asked:* I call `claude-opus-4-5-20251101` through the Claude Messages API. My last message is an `assistant` message that opens a JSON object, and I just added `output_config.format` with a schema. Now every call returns a 400 error.

*Answered:* That closing `assistant` message is a prefill: text you write and place last in `messages` so that Claude continues it. Claude 4.5 and earlier models accept one unless the model is retired on your platform, but three limits come with it:

| The prefilled request... | Result on Claude 4.5 and earlier models |
| --- | --- |
| has a prefill that ends in whitespace | 400 error |
| also sets `output_config.format` | 400 error |
| also sets `thinking.type` to `enabled` | no error, and thinking is treated as off |

You hit the second row. Both of the first two rows share a status code, so confirm by reading the error's `message`, which states the cause in each case.

For JSON that must match a schema, keep `output_config.format` and drop the prefill. That setting is structured outputs, the feature that makes the response follow your schema. Delete the trailing `assistant` message so that `messages` ends with a `user` message, then resend.

The same change prepares you for a model move. Claude Opus 4.5 is deprecated on Anthropic-operated platforms, and its recommended replacement doesn't accept a prefill. Models outside the Claude 4.5 and earlier group return a 400 error for any prefill at all.